If Anthropic's example desk pet firmware fails to pair, fails to render or crashes on boot, a fix for that bug is a contribution the maintainers will take, because such bugs keep the code from working as a reference. They will also take corrections where the BLE (Bluetooth Low Energy) protocol docs in `REFERENCE.md` are wrong or unclear. These are the two categories under "What we will take" in the CONTRIBUTING.md of anthropics/claude-desktop-buddy on GitHub.